Ravi maintains an open-source plugin system with community add-ons under `plugins/contrib/`. He committed review instructions in that folder, asking for a version check on every add-on, and nothing happened.

The folder name is the cause. Code Review, which reviews pull requests as part of Claude Code, ignores a `REVIEW.md` (review-only instructions) located in or below a subdirectory with a third-party code name. Those names are `vendor`, `third_party`, `third-party`, `thirdparty`, `node_modules`, `bower_components`, `external`, `extern`, `deps`, `godeps`, `pods`, `carthage`, `site-packages` and `contrib`. A match needs the whole subdirectory name, can occur at any depth, and ignores case, so `Pods` counts as well. Ravi can move his check to the root `REVIEW.md`, or up to `plugins/REVIEW.md`, which applies as a subdirectory file on a protected branch.